**Why Claude isn't offered uploads in browser use until you opt in**

Out of the box, a `browser_toolset_20260801` entry in a Claude API request gives Claude no member for putting files into a page's file input, because that capability ships turned off and is best left off unless a task needs it. Once it is enabled, Claude points at the file-input element by reference (`target: RefTarget`) and says which files to set. It can list locations on the executor's filesystem in `paths`, documents staged by your application in `document_ids`, or the two together, but it cannot omit both. The member is called `file_upload`.